Databases, filesystems and internal APIs hold the data and perform the work, while people ask for things in everyday sentences. Something has to link the two sides. With the Claude API, Claude reads the conversation, picks a suitable operation from those the developer has offered, and emits a structured request that code then executes against the existing system. This bridge between natural-language requests and the systems that fulfill them is tool use.